**Is there automatic security scanning for custom Skills in Claude Enterprise?**

*I'm an admin and would love to stop reviewing Skills by hand. Is there a scanner, and where's the switch?*

A scanner exists, but manual review stays. Claude Enterprise organizations can enable automated security scanning for custom Skills in claude.ai and Claude Cowork. In claude.ai, open **Organization settings**, go to the **Policy settings** page, and turn on **Plugin security scanning**.

Enable it if it is available to your organization. Treat it as a complement to the manual review checklist (reading all Skill files, sandboxing scripts, checking for credentials and network calls), because it does not replace that checklist. It also doesn't cover Skills uploaded through the Claude API.